**Q: I'm an Owner in our subsidiary's Claude organization, but the parent company's organization is the one we want connected to Slack. Can I do the Claude Tag pairing myself?**

Not with that role alone. Pairing, the step that links a Slack workspace to a Claude organization so that Claude Tag can work in its channels, is Owner-only. The person doing it must be an Owner or Primary Owner in the specific Claude organization that will hold the pairing. Owner status in another Claude organization does not apply, so your role in the subsidiary's organization doesn't carry over. An Owner or the Primary Owner of the parent company's organization has to complete the pairing, and that organization must be on a Team or Enterprise plan.